**My team pastes the same long prompt into Claude every time we do a certain report. Would turning it into a skill save anything on our Enterprise plan?**

Yes, in two ways. A skill is a customization that loads only when a task calls for it, which uses fewer tokens than re-sharing the prompt each time. Tokens are the small chunks of text Claude counts as it reads and writes, and under a typical Claude Enterprise agreement they are how pooled consumption is measured, so the saving shows up in your organization's spend. The second gain is consistency: a skill is more consistent than a prompt your team re-shares by hand on every run.